**Worked example: four role changes in a Claude for Government tenant**

Dana is a tenant administrator, which means she manages her agency's tenant and its organizations from the tenant portal. She has four requests in her queue.

**Request 1: make Luis an Owner.** Group mappings, which assign roles from group membership, make Luis a User. An Owner tried first and couldn't choose **Owner** on the **Users** page, which blocks that choice for Owners where mappings would undo it. Release 2026.11.13.1 gave Primary Owners and tenant administrators a way to make the change, so Dana does it. The Compliance API's `user.role_changed` activity carries `owner_pinned: true`.

**Request 2: make Priya a tenant administrator.** Priya is an active member and not an Owner. Dana promotes her on the **Admins** page, because release 2026.11.19.1 removed the need to make a member an Owner first. Adding someone by email address, introduced in the same release, isn't open to Dana, since her tenant has already connected single sign-on.

**Request 3: move Primary Owner Sam to another seat tier.** Release 2026.11.12.1 allowed tenant administrators to do this unless the organization manages its own billing account. Sam's organization doesn't, so Dana proceeds. She isn't one of that organization's Primary Owners, so `user.seat_tier_changed` carries `by_tenant_admin: true`.

**Request 4: explain a warning about Kim's Primary Owner role.** A colleague saw a warning before removing that role from Kim. Dana recognizes it from release 2026.11.19.1: once the role is gone, routing rules can move the person to another organization. She suggests reviewing those rules before confirming.